Questions about threats in a Defense.com portal map onto a set of named tools that Claude can be given. Priorities appear in the names `get_biggest_risks` and `get_threat_to_remediate_first`, and recent activity in `get_new_threats` and `get_latest_detections`. Filtering shows up in `search_threats_by_keyword`, `get_threats_by_assignee` and `get_threats_by_source`, while `get_threat_details_with_context` is named for detail on a threat. All eight are the threat-query tools of the Defense.com Threat Analysis plugin for Claude.